**Q: Zoom Video SDK, day-by-day usage numbers. Which call?**

Send a GET request to `/videosdk/report/daily`. The Zoom Video SDK API summarizes this operation as "Get daily usage report", and its operation ID is `vsdkReportDaily`. With the base URL attached, the request line is:

```
GET https://api.zoom.us/v2/videosdk/report/daily
```

The partner-built Zoom plugin for Claude (anthropics/knowledge-work-plugins) files this endpoint under the Video SDK Reports tag in `video-sdk-api.md`, as one of five report operations. That reference is meant for endpoint discovery, and it advises looking up the exact scopes on the operation's Zoom API Hub page before implementation.